**Request headers sends values verbatim**

Under **Request headers** in Claude's **Add custom connector** dialog, Claude sends the value exactly as entered, with no authentication scheme or other prefix added. For an `Authorization` header:

| You enter | Claude sends |
| - | - |
| `Bearer your-token` | `Authorization: Bearer your-token` |
| `your-token` | `Authorization: your-token` |

Most servers that use bearer tokens reject a value that lacks the scheme, so type `Bearer `, with its trailing space, followed by the token.